`chat_cowork_unified_metrics` records a skill's use while members had Chat and Cowork unified (Cowork's features inside claude.ai chat) turned on. In a row from the Claude API's Get Skill Usage endpoint it has two parts, `chat` and `sessions`:

```json
"chat_cowork_unified_metrics": {
  "chat": {
    "distinct_conversation_skill_used_count": 0
  },
  "sessions": {
    "distinct_session_skill_used_count": 0
  }
}
```

Both counts are approximate (typical error <2%) in date-range mode and null where they cannot be computed. The object is omitted where Chat and Cowork unified is not available. Access requires a Claude Enterprise plan and a key with the `read:analytics` scope.